A developer has a script that uses Claude to label support tickets by intent and now needs to connect it to the company's help desk. One step is fixed in advance: the script gets wrapped in a service. The open question is whether tickets arrive through webhook events sent by the help desk (push-based) or through scheduled fetches made by the developer's code (pull-based). The answer depends on what APIs the support ticketing system provides.